An HR generalist at a software firm has five minutes between meetings to record an absence, and she wants to know what to gather so she can answer everything at once.

The log-leave skill in the employment-legal plugin, from Anthropic's claude-for-legal repository, tells Claude to ask all its intake questions in a single prompt and not one at a time. After `/employment-legal:log-leave`, the questions cover:

- the employee's name or role (anonymized is fine)
- the state where they work, which determines which rules apply
- the leave type
- the leave start date
- whether the leave is intermittent
- the expected return date, left blank if unknown
- whether the designation notice has been sent, and if so when
- whether medical certification has been requested, and if so when

With those eight items ready, she can reply to the whole prompt in one message.